Marta runs identity for a freight company on Okta. She wants dispatchers to reach the company's LLM gateway from Claude Desktop with their work accounts, and a colleague has handed her a redirect address with no port, taken from a Microsoft Entra ID setup.

Claude Desktop's gateway single sign-on supports Okta, but that address won't do. Okta matches the redirect URI exactly, port included. In the Okta Admin Console, Marta creates a **Native** application with the **Authorization Code** and **Refresh Token** grant types. She picks a fixed port, such as `53180`, and registers:

```text
http://127.0.0.1:53180/callback
```

She enters that port as **Redirect port** in Claude Desktop. If the configuration is managed from the Enterprise Admin Console and developers also sign in to the gateway from Claude Code in the terminal, a second redirect URI is needed, and it uses the same port.